Anders, a security engineer at a music streaming company, blocked Claude Code from reading the `secrets` folder and considered the job finished. Then he watched a helper script open a file in that folder without trouble.

His organization's Claude Code managed settings contained this:

```json
{
  "permissions": {
    "deny": [
      "Read(./secrets/**)"
    ]
  }
}
```

The script's behavior is expected. With `Read` deny rules alone, programs such as scripts and MCP servers can still open the denied files, so Anders shouldn't treat the rule as a complete lock on the folder.

For the MCP server part of the gap, Claude Code offers a separate control: an administrator sets a managed MCP allowlist, which limits which MCP servers developers can run. Anders keeps his `Read` rule and adds the allowlist to narrow down the servers in use.